# Troubleshooting: A Terminated Claude Session Still Seems to Have Access

**Symptom:** You ended a session from your Claude account's list of logged-in devices and browsers, yet something still appears to be signed in.

**Expected behavior:** Once a session is terminated, that device must log in again to access the Claude account. There are two known exceptions, covered in checks 2 and 3.

**Check 1: Did the termination finish?**
Remote termination ends with a confirmation. Return to the list by clicking the profile icon in the bottom-left corner, opening Settings > Account, and scrolling to Active sessions. On the updated Settings layout this area is titled "Where you're logged in," so a missing "Active sessions" heading does not mean the feature is gone. Find the session, click the three-dot menu (⋮) next to it, select "Log out," and confirm in the modal that appears.

**Check 2: Is the remaining access through Claude Code?**
Terminating a session logs the device out of the Claude account but not out of Claude Code. If you end a laptop's session and Claude Code on that laptop keeps working without a new login, the feature is behaving as designed.

**Check 3: Is the device an Apple Watch?**
An Apple Watch signs in again by itself when it is near your iPhone. Ending the watch's session from the list therefore does not keep Claude for Apple Watch signed out.